# How to Join a Session with the Zoom Video SDK for Linux

The Zoom Video SDK for Linux is a C++ library for video sessions. The video-sdk/linux skill, part of the partner-built Zoom plugin in the anthropics/knowledge-work-plugins repository, shows how a bot joins a session. The steps below assume `video_sdk_obj`, the `IZoomVideoSDK*` returned by `CreateZoomVideoSDKObj()`, has already been initialized.

**Step 1: Identify the session and yourself.** Create a `ZoomVideoSDKSessionContext` and fill in `sessionName`, `sessionPassword`, `userName` and `token`. The token is a JWT.

**Step 2: Pick an idle timeout.** `sessionIdleTimeoutMins` is measured in minutes. The skill uses 40, and 0 means the session never times out.

**Step 3: Set media options.** Turn local video on, connect audio, leave it unmuted, and set `autoLoadMutliStream` to true. The skill's code spells that field "Mutli".

**Step 4: On headless Linux, attach virtual audio.** Allocate a `ZoomVideoSDKVirtualAudioSpeaker` with `new` and assign it to `virtualAudioSpeaker` before joining.

**Step 5: Join.** Pass the context to `joinSession`, which hands back an `IZoomVideoSDKSession*`.

```cpp
ZoomVideoSDKSessionContext session_context;
session_context.sessionName = "session-name";
session_context.sessionPassword = "password";
session_context.userName = "Linux Bot";
session_context.token = "jwt-token";
session_context.sessionIdleTimeoutMins = 40; // 0 = never timeout
session_context.autoLoadMutliStream = true;
session_context.videoOption.localVideoOn = true;
session_context.audioOption.connect = true;
session_context.audioOption.mute = false;

// For headless Linux - use virtual audio
ZoomVideoSDKVirtualAudioSpeaker* vSpeaker = new ZoomVideoSDKVirtualAudioSpeaker();
session_context.virtualAudioSpeaker = vSpeaker;

IZoomVideoSDKSession* session = video_sdk_obj->joinSession(session_context);
```